**Looking up MSCI index methodology through Claude**

Index methodology is the subject of three tools that MSCI makes available to Claude. One is a listing tool, `list_index_methodologies`, and two are search tools, `search_index_methodology` and `search_index_methodology_stack`. All three come with the MSCI Connector, the Claude marketplace entry that lists 24 tools in total and that MSCI describes as entitlement-based access to its proprietary data and analytics.